Each quarter, an investor relations analyst called Kenji retypes revenue and growth figures into the text that he sends to Claude, and last time he transposed two digits.

He can let Python supply the numbers. The Claude Cookbook notebook "Claude Skills for financial applications" (October 15, 2025) extracts or computes values first, for example revenue per quarter from a pandas DataFrame or year-over-year growth, and inserts them into an f-string prompt for Claude's Excel and PowerPoint Skills (beta):

```python
q4_2024_revenue = 14500000
q4_2023_revenue = 12300000
yoy_growth = (q4_2024_revenue - q4_2023_revenue) / q4_2023_revenue * 100

prompt = f"""
Slide 2 - Financial Highlights:
Revenue: $14.5M (+{yoy_growth:.1f}% YoY)
"""
```

An f-string is a Python string that fills in the expressions between braces, and `:.1f` formats the growth rate to one decimal place. Kenji then sends the finished `prompt` as the user message of his Skills request.